**What naming collisions should I check for before adding the browser use tool to a big existing `tools` array?**

Check two things. A Messages API request can contain only one browser toolset entry (`browser_toolset_20260801`), and no other entry in `tools` can be named `browser`. If you already have a custom tool with that name, rename it.

Overlap with member names is allowed. A custom tool, or a member of the computer toolset, can be called `screenshot` even though the browser toolset has a `screenshot` member. Claude's calls to browser members carry `"toolset_name": "browser"`, and that field distinguishes them, so route on `toolset_name` together with `name` in your dispatcher.